"It answered hello, so we're done," says a developer after the first successful call from a comic-book translation pipeline. The pipeline is leaving Claude Models on Google Cloud (Google managed), where it used a multi-region endpoint, for Claude Models on Google Cloud (Anthropic managed). It does far more than send a greeting.

A passing test shows that the setup works, but two reviews remain. The first concerns features: the developer lists each Claude feature that the code uses and checks it against the feature support of the Anthropic managed offering. Messages API calls otherwise stay as they are, apart from model IDs.

The second concerns location. Code that uses a multi-region or regional endpoint today should be checked against the location that the Anthropic managed offering uses, which is covered under project, location, and workspace resolution. After that, the developer runs the pipeline's own code.